During code review at a sports analytics company, a reviewer leaves a comment on a script that purges duplicate uploads from Claude chats: "If the matcher is wrong, how do we get the file back?" The author had assumed there was a trash folder.

There is none for a hard-delete. Content removed through a `DELETE` endpoint of Claude Platform's Compliance API is not retained. The deletion is permanent, no recovery window follows, and the caller of the endpoint is the one who controls it.

Any workflow that might issue a hard-delete, whether this purge or a rule that enforces data loss prevention, should run in a fixed order. It first retrieves the target content through the Compliance API, then writes that content to the company's own archive, and only then sends the `DELETE` request.